**What lives under `span.*` in Claude Managed Agents? I expected context compaction to be in there and couldn't find it.**

The `span` namespace covers two kinds of activity. Model inference is bracketed by `span.model_request_start` when it begins and `span.model_request_end` when it completes. Grader progress is reported by `span.outcome_evaluation_start`, `span.outcome_evaluation_ongoing` and `span.outcome_evaluation_end`, which belong to outcome-oriented sessions, the rubric-graded loops that you start by sending `user.define_outcome`.

Compaction sits in the `agent` namespace instead. When the conversation context is compacted, the session emits `agent.thread_context_compacted`. A filter that keeps only event types beginning with `span.` will capture inference and grading but drop compaction, so add that event type explicitly if you want it on the same timeline.